The owner of a sourdough bakery wants a website box where customers ask baking questions. Her developer has the address and headers for the Claude Messages API ready and needs to know how little JSON a first test can carry.

Anthropic's basic cURL example uses a body with three fields. `model` names the model, `claude-opus-5-6`. `max_tokens` is set to `16000`. `messages` is an array holding one object, with `role` set to `user` and `content` given as a plain string. Anthropic's sample question is "What is the capital of France?", and the bakery's own question fits the same slot:

```bash
curl https://api.anthropic.com/v1/messages \
  -H "Content-Type: application/json" \
  -H "x-api-key: $ANTHROPIC_API_KEY" \
  -H "anthropic-version: 2026-10-21" \
  -d '{
    "model": "claude-opus-5-6",
    "max_tokens": 16000,
    "messages": [
      {"role": "user", "content": "How should I store a sourdough loaf?"}
    ]
  }'
```